Marguerite, who maintains an export script for a marketing agency, notices something odd. A logo that a designer shared in a Claude chat as a PNG in autumn 2026 came back as a smaller JPEG with no embedded details, and she suspects a bug in her code.

This is the expected behavior of the Claude Compliance API endpoint `GET /v1/compliance/apps/chats/files/{claude_file_id}/content`. An image file created before December 15, 2026 (UTC) usually downloads as a JPEG copy, and so does an image whose original is unavailable. The copy may be resized, and it carries no embedded metadata such as location or Content Credentials.

Images created on or after that date download as the original file in its own format, with their metadata, unless the original is unavailable. Marguerite's script should therefore not assume that an older image keeps its format or dimensions.